Debugging a Claude Managed Agents session does not have to begin with writing code that reads events. Developers and Admins, and only those users, can examine the session visually in the Console. The path is the sidebar entry **Managed Agents**, followed by **Sessions**, and it leads to the Console session viewer. Check it before parsing the event stream by hand.